Moving to a second workspace or organization with the `ant` CLI for the Claude API takes more than signing in again, since each sign-in is stored under a profile that reuses the organization and workspace it already has. There are two routes. You can change the profile's organization or workspace and repeat the sign-in. You can also leave that profile as it is and sign in under a new name, as in `ant auth login --profile work`, which creates `work` when it doesn't exist.